**"SSH to this device isn't available" (Claude Desktop)**

Claude Desktop shows this error when two conditions hold together. The SSH host resolves to the device itself, through `localhost`, `127.0.0.1`, or a tunnel or port forward that ends on the device. At the same time, the `allowedWorkspaceFolders` setting restricts workspace folders. The user can connect to a different host. A local session is the other choice, unless `disableDesktopLocalSessions` turns local sessions off.